An API key's scope decides whether a PHP application must state its workspace when calling the Claude API. If the key is a personal key or a service account key scoped to the organization, requests made through the Anthropic PHP SDK need to carry the workspace ID. Other authentication options exist too, Workload Identity Federation among them. For the organization-scoped key, the workspace ID goes in a request header called `anthropic-workspace-id`.